**One access audit for both company plugins and personal plugins?**

*I'm building a "who can use what" report with the Claude Enterprise Plugins API. Is there a single permissions field I can read for every plugin?*

Access works differently depending on `owner.type`, so your report needs two branches. For `organization` plugins, installation settings decide who can use them: read `GET /v1/organizations/plugins/{plugin_id}/installation_settings`. For `user` plugins, which live in a member's personal marketplace, shares decide: read `GET /v1/organizations/plugins/{plugin_id}/shares`.

Both reads accept an Enterprise Admin API key with the `read:plugins` scope. The branches also differ in what you can fix afterward. Installation settings can be set and removed through the API, while shares are read-only there, since only the owning member manages them, in claude.ai.